Per-message `effort`, set through a system message's `output_config` under beta `mid-conversation-output-config-2026-07-01`, has model limits on two platforms. Claude Platform on AWS does not offer it for the Claude Mythos models. Microsoft Foundry offers it for every supporting model: Claude Fable 5.2, Mythos 5.2, Fable 5.1, Mythos 5.1, Opus 5, Opus 5.6, Sonnet 5.6, Opus 5.5, Sonnet 5.5 and Haiku 5.5. On Foundry, however, Claude Opus 5.6 and the Fable and Mythos models have it only on Hosted on Anthropic deployments.